**Q: My understanding is that step one of hooking any MCP server up to Claude is exposing it on the internet. We have one that has to stay internal, so do we have to rebuild it as a public service?**

No, a public endpoint isn't a requirement. MCP tunnels are meant for exactly this case: Claude needs to use a Model Context Protocol (MCP) server that can't have a public endpoint. The tunnel gives Claude a path to the server inside your private network, using connections that start on your side, so the firewall needs no inbound rules.

Pick the product where you'll use the server. Claude Enterprise offers tunnels through your Anthropic account team. Claude Platform has them in research preview, with access by request.